**`/team-onboarding` in Claude Code**

`/team-onboarding` is a slash command that Claude Code added in version 2.1.101, released April 10, 2026. Running it generated a ramp-up guide for a teammate. The material for the guide came from the local Claude Code usage of the person who ran the command.

```
/team-onboarding
```